**Advisor results that the client can't read**

A Claude Managed Agents (beta) advisor, the second model that an agent consults, doesn't always expose its advice to the client application. With some advisor models, the agent reads the full advice while the client sees only a placeholder. This affects model migrations, because a new agent model might pair only with an advisor of that kind. Developers whose code reads the advice should check how consultations work before changing either the agent's model or the advisor's model.